A scheduled task can supply app content to a custom widget in Claude for iOS (a widget Claude makes in a chat, in beta on Pro, Max, and Ultra). A widget that gets an app's content from a scheduled task or a chat doesn't ask for permission. The task can use most apps connected to Claude, including ones connected later, and deleting the task stops new content. Deleting the widget removes its content from the widget, but copies may remain elsewhere, for example in the chat where the widget was made.